**Finding Build-platform credentials for the Zoom scribe skill**

Anyone configuring JWT (JSON Web Token) authentication for the Zoom plugin's scribe skill first needs to locate the Build-platform credentials. The place to look is the Build app credential page in the Zoom developer portal, according to the scribe environment-variable reference in the partner-built Zoom plugin (anthropics/knowledge-work-plugins). The issuer key found there is stored as `ZOOM_API_KEY`, and the signing secret is stored as `ZOOM_API_SECRET`.